BEES, the Benevolence Enhancing Expert System, is the Claude-powered platform built by the team at Brian Impact Foundation, a nonprofit that supports individual innovators through fellowships. According to Anthropic's case study, the team uses BEES for two use cases. The first is identifying prospective fellowship candidates, and the second is reviewing fellowship applications.